The content of the AI rules that Claude drafted for her mentoring nonprofit looks right to volunteer coordinator Hana, but the document reads like a list of warnings. She has started cutting and pasting blocks of text in Word to soften it, and the headings are now a mess.

Hana doesn't have to rearrange it by hand. If the default structure of an AI usage policy feels too restrictive, Claude can help reorder the sections. In the same conversation she might write: "This structure feels too restrictive. Reorder the sections so approved use cases come before restrictions." Leading with what staff can do, such as donor communications, grant research and administrative tasks, presents the policy as enabling responsible use. The request changes the order only, so the restrictions stay in the policy and appear later.